A marketing agency's brief-writing tool needs brand files from a remote server that sits behind an OAuth sign-in. The developer sends the request without credentials, assuming that a login step will come up midway.

With the MCP connector (beta), which reaches remote Model Context Protocol (MCP) servers from the Messages API, the order is the reverse. The application completes the OAuth flow first, gets an access token and only then calls the API, passing the token as `authorization_token` in the server definition:

```json
{
  "mcp_servers": [
    {
      "type": "url",
      "url": "https://example-server.modelcontextprotocol.io/sse",
      "name": "authenticated-server",
      "authorization_token": "YOUR_ACCESS_TOKEN_HERE"
    }
  ]
}
```

Refreshing the token is the developer's job as well, so the agency's backend should renew it as needed and put the current value in each request. The request also carries a matching `mcp_toolset` in `tools`.